**Is compaction one feature with one beta header?**

*I figured I'd set a single flag and be done. Also, is any of this generally available yet?*

There are two server-side kinds in the Claude API, and each has a beta header of its own, so no single flag covers both. Compaction on demand summarizes older turns when you send a request for it. Compaction at a token threshold summarizes them when input tokens reach a trigger you set. As for availability, both kinds are in beta. Anthropic's recommendation is to use on-demand compaction wherever it is available, since it covers more common use cases. Its header is `compact-2026-09-04`. Check platform support separately for the kind you pick, because compatibility is listed per kind.